A backend engineer at an invoicing company has his consent screen working for Claude's one-click administrator setup, but he can't see how Claude learns where to send the customer's issuer URL afterward.

The answer is the token response. In express admin setup for Enterprise Managed Auth, the feature on Claude Team and Enterprise plans that connects an organization's users to a connector automatically, Claude exchanges the authorization code at his token endpoint. His response has to name the setup endpoint in one extra field, `ema_setup_endpoint`:

```json
{
  "access_token": "setup-access-token",
  "token_type": "Bearer",
  "expires_in": 300,
  "scope": "ema_issuer:manage",
  "ema_setup_endpoint": "https://auth.example.com/ema/trusted-issuer"
}
```

That URL must use `https` and share an origin with his issuer, token endpoint, or MCP server. The response includes no refresh token. Claude then sends the issuer, the party that signs identity assertions for the customer, to that address.